If Claude Code's CLI rejects your server name while you add a local Model Context Protocol (MCP) server, check what comes just before the name. When an environment variable pair sits directly in front of it, the CLI treats the name as another `KEY=value` pair. That happens because `--env` in `claude mcp add` takes several pairs. Separating the two with at least one other option fixes it, as `--transport stdio` does for the name `airtable` here:

```bash
claude mcp add --env AIRTABLE_API_KEY=YOUR_KEY --transport stdio airtable \
  -- npx -y airtable-mcp-server
```